Guarding an edit against a concurrent change and choosing the configuration a session runs are distinct jobs in Claude Managed Agents, though one word serves both. The number 3 sent with an agent update says "apply this only if the agent is currently at 3", and leaving it out applies the update unconditionally. The number 3 in a session's agent reference, `{type: "agent", id, version: 3}`, says "run this session on the third configuration", and leaving it out selects the latest. In both places the optional field is called `version`.